**Printing a Managed Agents turn live**

Showing an agent's progress in Claude Managed Agents takes four event cases. Its words come from text blocks in `ev.content` on `agent.message`, and each tool it calls is identified by `ev.name` on `agent.tool_use`. Reading stops when `session.status_terminated` arrives, or when `session.status_idle` arrives with `ev.stop_reason.type == "end_turn"`. A `for ev in stream` loop matching on `ev.type` handles all four. Claude Cookbook notebooks avoid repeating that Python loop by importing it from their own `utilities.py` under the name `stream_until_end_turn`.

```python
from utilities import stream_until_end_turn

stream_until_end_turn(client, session.id)
```